**Reference: the Claude for Government account pages**

People who use Claude Desktop with Claude for Government find their account information in the web portal. To reach it, open a browser, go to the agency's Claude for Government address followed by `/gateway`, and sign in. Three pages cover a user's own account.

| Page | What it shows |
|---|---|
| **Account** | Who you are and what access you have |
| **Usage** | How much of your allowance is used, and when it resets |
| **Sessions** | Every place you are signed in, with **Sign out** on each row |

**Allowance and limits.** The allowance is the usage available to you. Should a limit fill, your access pauses, and it stays paused until that limit resets. The Usage page gives the reset time.

**Ending a session yourself.** On the Sessions page, find the row for the place you want to sign out and select **Sign out** on that row.

**Sessions that end on their own.** In Claude Desktop, a session ends after a stretch of inactivity whose length the agency decides. The app then asks you to sign in again. Selecting **Sign in again** opens your browser, and once you finish signing in there, the app reconnects. The chats you had are still on your computer.